Chloe, a finance analyst, likes exact figures, but her slide full of seven-digit numbers left the board squinting. One member asked whether the totals were good or bad compared with last year, and the slide didn't say.

The executive-briefing skill in Anthropic's claude-agent-sdk-demos repository gives Claude four data presentation rules for briefings aimed at executives. The first is to round numbers for readability; its example is "$2.3M" rather than "$2,347,892". The second is to compare figures to benchmarks or previous periods. The third is to highlight deltas, meaning the changes between figures, and trends. The fourth is to use comparisons that resonate, and the example is "10x faster" rather than "900% improvement".

Applied to Chloe's slide, the rules shorten each total, set it beside the earlier period and point out the change. Complete data tables go in a separate appendix file.